Armies of consultants used to spend years mapping workflows before an old COBOL system could be updated, and few were willing to take on the resulting timelines and costs. The effort was so large because business logic had to be reverse engineered, decades of evolved dependencies had to be untangled, and institutional knowledge surviving nowhere but in the code had to be translated. For these reasons, Anthropic's article on the topic treats COBOL modernization as a different kind of job from typical legacy refactoring.